$10bn is the dividing line for how a market size is typically rounded on a pitch slide. At or above it, figures go to the nearest $1bn (18.5 → $19bn). Below it, they go to the nearest $0.5bn or $0.1bn (2.3 → $2.5bn). For a range, precision follows that of the sources (14.9-22.1 → $15-22bn). Magnitude and template style can justify departing from these norms, according to the pitch-deck skill that Anthropic ships with the Pitch Agent plugin in its financial-services repository.